**Q: I've already worked with the site-level caller ID calls in Zoom Phone. What's the equivalent for a single user's customized outbound caller ID numbers?**

The user version has the same path ending under `/phone/users/{userId}` and the same three methods. The Zoom Phone API reference in the partner-built Zoom plugin (anthropics/knowledge-work-plugins) lists them under its Users tag:

```
GET    /phone/users/{userId}/outbound_caller_id/customized_numbers
POST   /phone/users/{userId}/outbound_caller_id/customized_numbers
DELETE /phone/users/{userId}/outbound_caller_id/customized_numbers
```

`GET` lists users' phone numbers for a customized outbound caller ID, with the operation ID `listUserCustomizeOutboundCallerNumbers`. `POST` adds phone numbers (`addUserOutboundCallerNumbers`), and `DELETE` removes them (`deleteUserOutboundCallerNumbers`). The paths are relative to the base URL `https://api.zoom.us/v2`.